# Troubleshooting: 400 error after editing the system prompt or tools in the Claude API

**Symptom.** An agent changes its system prompt or its `tools` partway through a conversation, and the Claude API answers with a 400 error. The error appears even though the edit was scheduled for the first request after a compaction, the step that stops a long loop from carrying its whole history forward.

**Why the timing seemed safe.** For cost, a natural break such as the first request after a compaction is the recommended moment for a change that invalidates the prompt cache. That advice concerns the bill, and it does not guarantee that the request is accepted.

**Cause.** Some Claude models run a prefix check, and on them an edit to the system prompt or `tools` can be rejected at a natural break too. Anthropic observed this on Claude Opus 5.5 and Claude Fable 5.2. Requests that made such an edit and sent earlier thinking blocks back received the 400 error, including when they were the first request after a compaction at a token threshold.

**Fix.** Leave the system prompt and `tools` as they are, and carry the change in `messages` where your platform supports it.

- New instructions go in a mid-conversation system message. This form also keeps the prompt cache. Confirm that your model supports it.
- A tool can be added, removed or turned off in a message. This capability is in beta.

**Related setting.** If the agent also changes effort at that point, per-message effort is the cache-preserving alternative to changing top-level `effort`. It is in beta, and support varies by model.